A freelance interior designer has seen a colleague's conference sign-up made with Claude and assumes the technique is only for events. What he needs is a questionnaire for new clients and, later, a way to ask them how the project went.

Both fit. Claude can design professional interactive PDF forms (documents filled out in a PDF reader) for event registration, client intake, feedback surveys and applications, tailored to the requirements he gives. His new-client questionnaire is a client intake form, and the post-project questions make a feedback survey. If he hires an assistant, an application form is also possible. In each case he tells Claude the kind of form, the information to gather, who will complete it and which fields or sections to include.